`webinar:read:branding` is the Zoom granular OAuth scope for getting a webinar's session branding, according to the Zoom plugin's scopes reference in Anthropic's knowledge-work-plugins repository. For wallpaper, the reference lists `webinar:write:branding_wallpaper` to upload and `webinar:delete:branding_wallpaper` to delete. For virtual backgrounds, it lists `webinar:write:branding_virtual_background` to upload one and `webinar:update:branding_virtual_background` to set the default. All five scopes are also given with `:admin` and `:master` suffixes.